**Q: My `fallbacks` list has two backups precisely so that the third model covers for an overloaded second one. That works, right?**

It doesn't. In the Claude API's server-side fallback (beta), where a refused request is retried on another model, a rate-limited or overloaded fallback model ends the chain. No later entry in `fallbacks` runs, so your third model is never tried.

You won't see the busy model's 429 or 529 error either. What comes back is the refusal from the model before it. To recognize the situation in code, read `stop_details.recommended_model` on that refusal: for a rate-limited or overloaded fallback model, it names that model.